**Relations passed by `summarize_entity(name)`**

`summarize_entity(name)`, a Python function in the Claude Cookbook guide "Knowledge graph construction with Claude", hands `claude-sonnet-5-5` the entity's graph neighborhood along with its excerpts. It covers both directions of the NetworkX graph `G`. Outgoing edges from `G.out_edges(name, data=True)` become lines of the form `- name --predicate--> target`. Incoming edges from `G.in_edges(name, data=True)` become `- source --predicate--> name`. The two groups are joined into one `relations` string for the prompt.

```python
relations = (
    "\n".join(
        f"- {name} --{d['predicate']}--> {tgt}" for _, tgt, d in G.out_edges(name, data=True)
    )
    + "\n"
    + "\n".join(
        f"- {src} --{d['predicate']}--> {name}" for src, _, d in G.in_edges(name, data=True)
    )
)
```